Finding out which of CLAUDE.md, rules, skills and other configured files have exceeded their size budgets, and getting suggestions for trimming the ones that are over, is the purpose of one part of a Claude marketplace plugin. The plugin is Long Session, and its listing gives this part the name "budget" among the items the plugin includes.